**Q: I use Claude Code every single day, so my claude.ai login keeps renewing itself, doesn't it?**

It doesn't. Using Claude Code does not extend a stored claude.ai login, however often you work in it.

Check the end dates by running `claude auth status --text` in your shell. On Claude Code v2.1.318 or later, the line starting with `Sign-in` shows a window such as `between 2026-11-20 and 2026-11-23`. Before the earlier date arrives, sign in again in the browser with either `/login` inside Claude Code or `claude auth login` in your shell.

Should the line read `any day now` or `may have ended`, sign in right away.